Priyanka, a market researcher, keeps messaging her IT admin to ask how much Claude she has used lately. Her company is on a Claude Enterprise plan, and her seat is usage-based.

She can check for herself at Settings > Usage, in Claude on the web or in Claude Desktop. The page shows her own usage and nobody else's, so it won't let her look up a teammate's figures.

This view is for usage-based seats on an Enterprise plan. When her friend at another company, who has a seat-based Enterprise seat, opens Settings > Usage, he sees a different page. The same holds for users in organizations with FERPA or HIPAA protections: they also get a different Settings > Usage page.